Choosing a pattern for her wedding invitations, Sofia wants to flip through many versions of one design and return later to the one she liked.

The algorithmic-art skill in the anthropics/skills repository handles this through seed navigation. A seed is a number that fixes the random choices, and the skill requires that the same seed always produce identical output. The artifact Claude builds must include:

- a display of the current seed number;
- "Previous" and "Next" buttons to cycle through seeds;
- a "Random" button for a random seed;
- an input field to jump to a specific seed.

The skill also calls for generating 100 variations, using seeds 1-100, but only when the user requests them. Sofia can step through versions, note the number shown for her favorite, and type it into the input field later.